Real estate paperwork such as a repair request, an agency agreement, a touring agreement, an addendum, a disclosure or a brokerage's own form can come from the brokerage's library in TurboOffice. Where none of the other skills composes such a document, the Turbooffice plugin in the Claude marketplace assigns it to a separate skill, listed under the name forms.